A platform engineer at a game studio wants to write the opening instructions Claude receives on each pull request himself, in his team's own style, yet still have the discussion and the changed files included. Replacing the built-in instructions without losing that context is his problem.

Anthropic's roadmap to `v1.0` for the Claude Code GitHub Action, ROADMAP.md in anthropics/claude-code-action, planned "Customizable base prompts" for this. The base prompt is Claude's initial context, and the item promised full control over it through template variables such as these:

```
$PR_COMMENTS
$PR_FILES
```

Users would be able to replace the default prompt entirely while still accessing key contextual data through such variables. The roadmap named these two as examples, followed by "etc." It was written during the beta and stated that it was subject to change.